**MCP tool names: verbs or nouns?**

Verbs. Anthropic's mcp-builder skill, in the anthropics/skills GitHub repository, has a best practices reference that asks for action-oriented MCP tool names that start with verbs such as get, list, search or create. Its snake_case examples include `search_users`, `create_project` and `get_channel_info`, and where a service prefix is added, the verb follows it, as in `github_create_issue`. Names should also be specific, because a generic name could conflict with tools from other servers.